Between innings at a minor-league ballpark, an assistant writes short lines for the scoreboard, and the operator has little time before play resumes. The developer wants a quicker setting and is willing to pay more for it.

Claude Managed Agents (beta) offers fast mode, which is switched on per agent through `speed` in the `model` object. Two conditions come with it. The chosen model has to support fast mode on Claude Managed Agents, and fast mode is billed at premium pricing, so the team should confirm the cost is acceptable before game day. In Python, with `claude-opus-5-5`:

```python
agent = client.beta.agents.create(
    name="Scoreboard Writer",
    model={"id": "claude-opus-5-5", "speed": "fast"},
    system="You write short scoreboard messages.",
)
```

The `speed` key sits next to `id`, which means `model` is passed as an object here and not as a plain model ID string.